A client message that calls an investment "risk-free," says the client "can't lose," or labels something "safe" in an absolute sense contains wording to be reworked, whoever reads it and whatever channel carries it. The same holds for "guaranteed," "assure," "promise" and "no risk." These terms open the list of language red flags in the SEC compliance checklist (a July 2026 snapshot) that Anthropic's Claude for Financial Advisors plugin includes with its compliance skill.